If you improved a skill that is already in your Claude organization's library and coworkers are still running the earlier version, the update is either unsubmitted or awaiting approval. On Team and Enterprise plans, the organization takes over management of a skill at publication. Users keep the approved version while a revision goes through the same review as before. The way to put a revision forward is to publish the skill again.